Long troubleshooting chats are normal for a home-network support agent built on Claude Sonnet 5.6 (`claude-sonnet-5-6`). To keep the history neat, its developer wrote a cleanup step that shortens old router logs the customer pasted several messages ago. The app then resends the whole conversation, including the thinking blocks, which hold Claude's reasoning from previous responses. Some of these requests now fail with a 400 error.

The topic to look up is preserved thinking. When you send thinking blocks back to the Claude API, editing earlier turns of the conversation can return a 400 error, and the cleanup step is such an edit. Adaptive thinking is always on in Claude Sonnet 5.6, with its depth controlled by effort. The preserved thinking guide at https://platform.claude.com/docs/en/build-with-claude/preserved-thinking explains why the error occurs, so the developer should read it before redesigning how old turns get trimmed.